Windsor.ai for Paid Media, a plugin in the Claude marketplace, can change ad accounts as well as report on them. Its listing sets two conditions on those changes. Claude asks the user to confirm each change. Anything newly created, meaning new campaigns, ad sets and ads, starts paused or as a draft.